"Rate Limit Use - Output Tokens" is a chart in the rate limit use section of the Claude Console Usage page (platform.claude.com/usage). It displays the hourly maximum number of output tokens per minute, abbreviated OTPM, alongside the current OTPM rate limit. The section's dropdown sets which model the chart covers. Access comes with the Developer, Billing, or Admin role.